**Q: Any numbers on how much time Cresta Conductor saves?**

A: Cresta reported one figure in Anthropic's October 5, 2026 article: Conductor cut initial deployment time roughly in half. The number is Cresta's own report. It applies to early use cases across Cresta and its partners, and it measures initial deployment time. Conductor is Cresta's natural language agent builder, built on the Claude Agent SDK, which guides teams from a blueprint for a customer experience agent through implementation, evaluation, and optimization.